To confirm that `DELETE /v1/organizations/telemetry_destinations/{destination_id}` succeeded, a Claude API caller looks for a 200 status and a body with two fields. One is `type`, whose value is `"telemetry_destination_deleted"`. The other is `telemetry_destination_id`, which reports the `tdst_...` ID of the destination that was just removed. This confirmation from the beta Delete a Telemetry Destination endpoint is named `BetaDeletedTelemetryDestination`.